# The architecture of Atlassian's internal AI platform

Atlassian sells Jira, Confluence and more than 20 other products to over 350,000 customers around the world, and AI is now built into everything the Australia-based company ships. To serve models across those products, Atlassian built an internal AI platform with Google Cloud. Anthropic's case study of the company describes how Claude fits into it.

At the center of the platform is an AI model gateway, which manages and interconnects AI workloads across providers. The gateway is built on Gemini Enterprise Agent Platform, formerly called Vertex AI, which serves as the primary routing path. Atlassian scales this framework on Google Kubernetes Engine, alongside Google Cloud's GPUs and TPUs. Sherif Mansour, Atlassian's Head of AI, gave the reasoning: "In the world of AI, you cannot use one tool for everything." In his account, working with Google Cloud and Anthropic lets Atlassian automatically send the right workload to the right model.

Two model families divide much of the agent work. Google's Gemini Flash family became the default for general-purpose customer agents after Atlassian moved the platform behind its high-volume custom agents onto it. Claude takes the complex, long-running work. Mansour called the effect of using both through Google Cloud "a rare trifecta," in which cost fell, quality rose and latency stayed optimized.

Rovo Chat is where Claude's work shows up first. It is the assistant built into Jira, Confluence and the rest of the suite to help customers move work forward, and millions of people use it. Claude is one of its models and acts as a base agent model. Atlassian has exposed thousands of tools and skills, and Rovo Chat picks the right ones from among them.